The finance controller at an architecture studio is building next quarter's budget and needs to know which Slack conversations with Claude the company pays for out of its shared funds, and how to keep that amount bounded.

For Claude Tag, which brings Claude into Slack on Team and Enterprise plans, billing depends on where the conversation happens. Work in channels and work in group direct messages bills to the organization's usage balance. A spend limit, found on the Usage page, caps how much of that balance Claude Tag can draw each month.

One-to-one direct messages from someone who has connected a Claude account are the exception. They bill to that person's own seat, like the rest of their claude.ai usage. On a Team plan the controller should also fund the balance first, because Claude Tag won't answer in channels until it is funded.